A journalist writing about corporate law has one recent adoption statistic, but her editor asks whether it reflects a one-year spike or a longer climb. She needs an earlier data point to set beside it.

Anthropic's guide "Claude for the legal industry" gives one, citing the 2026 FTI Consulting / Relativity General Counsel Report. Generative AI use among CLOs, meaning chief legal officers, climbed from 20% in 2023 to 87% in the 2026 report. The guide calls this longer-term trajectory even sharper than the single-year change, in which reported use within general counsel teams went from 44% to 87%. For her article, the accurate pairing is 20% for 2023 and 87% for the 2026 report, credited to FTI Consulting and Relativity.